**Which headers go on an AWS vault retrieval request?**

*I've got SigV4 signing in place for Claude Platform on AWS. Where do my session token and workspace ID fit when I fetch a Managed Agents vault?*

Each travels as a header. Anthropic's Claude Platform on AWS example for the beta Retrieve a Vault endpoint puts the session token in `x-amz-security-token` and the workspace ID in `anthropic-workspace-id`, next to the version and beta headers:

```bash
curl https://aws-external-anthropic.$AWS_REGION.api.aws/v1/vaults/$VAULT_ID \
    -H 'anthropic-version: 2026-10-21' \
    -H 'anthropic-beta: managed-agents-2026-04-01' \
    --aws-sigv4 "aws:amz:$AWS_REGION:aws-external-anthropic" \
    --user "$AWS_ACCESS_KEY_ID:$AWS_SECRET_ACCESS_KEY" \
    -H "x-amz-security-token: $AWS_SESSION_TOKEN" \
    -H "anthropic-workspace-id: $ANTHROPIC_AWS_WORKSPACE_ID"
```

That makes four explicit headers: `anthropic-version: 2026-10-21`, `anthropic-beta: managed-agents-2026-04-01`, `x-amz-security-token: $AWS_SESSION_TOKEN` and `anthropic-workspace-id: $ANTHROPIC_AWS_WORKSPACE_ID`. The response is the vault, a store of credentials for agents' sessions.